Politics, Sports, Technology, Entertainment and Business are the five labels available in the text classification example of the Claude Cookbook recipe on structured JSON with tool use (April 3, 2024). Claude learns them from the user message rather than from the tool's `input_schema`, which only defines a `name` string and a `score` number per category. The Python prompt ends with "Use the print_classification tool. The categories can be Politics, Sports, Technology, Entertainment, Business." The tool that receives the results is `print_classification`.